Is the Skill for you personally, or for one project? In Claude Code, the answer decides where its directory goes. Either way, the custom Agent Skill is a folder with a `SKILL.md` inside, Claude finds and applies it without manual activation, and no API upload is involved. A Skill meant for a project belongs under `.claude/skills/`, and a personal one belongs under `~/.claude/skills/`.